# Briefing: two rules for Zoom Windows Meeting SDK code

**Background.** "Common Build Errors and Solutions" is a troubleshooting guide for the Windows Meeting SDK. It ships with the Zoom plugin for Claude, which is partner-built and kept in the anthropics/knowledge-work-plugins repository on GitHub. Its opening claim is that the Zoom Windows SDK contains several header dependency bugs that lead to compilation errors. Two of its requirements can be checked while reviewing code.

**Include order.** The guide describes one sequence as mandatory and says that every file must follow it:

1. `<windows.h>` comes first.
2. `<cstdint>` follows, because it supplies `uint32_t`.
3. Other standard headers, such as `<iostream>` and `<vector>`, come next.
4. Zoom SDK headers, such as `<zoom_sdk.h>` and `<meeting_service_interface.h>`, come last.

**Listener coverage.** A listener class derived from the SDK interface `IMeetingServiceEvent` has to implement that interface's pure virtual methods, those marked `= 0`. The guide's list is written for SDK v6.7.2.26830 and labels eight methods as required by all versions:

- `onMeetingStatusChanged`
- `onMeetingStatisticsWarningNotification`
- `onMeetingParameterNotification`
- `onSuspendParticipantsActivities`
- `onAICompanionActiveChangeNotice`
- `onMeetingTopicChanged`
- `onMeetingFullToWatchLiveStream`
- `onUserNetworkStatusChanged`

A ninth method is conditional. When `WIN32` is defined, the listener must also implement `onAppSignalPanelUpdated`, which takes an `IMeetingAppSignalHandler*` parameter. The guide's example guards the override with a preprocessor check:

```cpp
#if defined(WIN32)
void onAppSignalPanelUpdated(IMeetingAppSignalHandler* pHandler) override;
#endif
```